**Question:** All my cells come from one batch. I believe I can leave out `batch_key` when I set up the data for PeakVI. Correct?

**Answer:** Correct. The `batch_key` argument is optional and is omitted for a single batch. The setup call itself still comes before creating the model: `scvi.model.PEAKVI.setup_anndata` registers the data in `adata` for PeakVI, the scvi-tools model for single-cell ATAC-seq. When there are multiple samples, the PeakVI reference in the scvi-tools skill of Anthropic's Bio-Research plugin first adds a batch column, for example from `adata.obs['sample_id']` or another appropriate column, and then passes that column's name:

```python
adata.obs['batch'] = adata.obs['sample_id']  # Or appropriate column

scvi.model.PEAKVI.setup_anndata(
    adata,
    batch_key="batch"  # Optional, omit for single batch
)
```